**Where Anthropic describes its CI on-call agent**

CI incident response at Anthropic is powered by an agent built by one of the company's own Continuous Integration engineers. That engineer, Sachin Malhotra, explained what his team built and how it works so that others could build something similar. His account appeared on August 18, 2026, under the title "Claude on call: How Claude Tag serves as Anthropic's first responder for CI/CD failures," and the product it covers is Claude Tag.